**Worked example: reading OEE and downtime on a pulse day record**

Below is part of a pulse day record, the daily site history defined in the claude-for-manufacturing plugin (anthropics/claude-plugins-official), for the Fairview site on production day 2026-08-30.

```yaml
oee: 0.712
availability: 0.874
performance: 0.833
quality: 0.978
quality_convention: "good ÷ (good + scrap); no rework column"
oee_basis: "time-weighted across 5 assets; DOOSAN-PUMA-03 excluded, no output recorded"
downtime_by_reason:
  - { reason_code: MECH-01, minutes: 51, events: 1 }
  - { reason_code: MECH-03, minutes: 44, events: 1 }
downtime_minutes_total: 95
open_outages: 0
uncoded_share: { events: 0, minutes: 0, of_events: 2, of_minutes: 95 }
blocked_safety_unknown: 0
```

All three components have values, so `oee` holds a site-level number between 0 and 1. Had any component been impossible to compute, it would be null and `oee` would be null too; the contract never substitutes 0 or 1.0. An `availability` above 1 from unscheduled overtime would be kept unclamped.

Two required strings explain the figure. `quality_convention` says whether quality is "good ÷ (good + scrap)" or first-pass yield, as the report stated it. `oee_basis` says how the site figure was rolled up and which assets were left out and why, here DOOSAN-PUMA-03 for having no recorded output.

The two downtime entries, each with `reason_code`, `minutes` and `events`, add up to the 95-minute total. Both the list and the total cover ranked records only, and both would be null if the downtime export were missing. `uncoded_share` reports downtime coded `Other` or left blank, none on this day.

The counts `open_outages` and `blocked_safety_unknown` track what the total leaves out. An outage still open at the day's end has null minutes, not 0, and sits outside the total. A diagnosis record held out for a missing `safety_flagged` stays outside every ranking, total and price.